Before a credentialing, licensing, or payer enrollment process can be codified into software, an engineer may need to know which payers will enroll a group only once it has a minimum number of credentialed providers, or what a particular state's regulations require. Rules like these are arcane and undocumented, according to Anthropic's article "How healthcare organizations use Claude Tag" (September 14, 2026). The article describes this as the situation of engineers at Medallion, where much of the work rests on such rules.